The code exchange in the Zoom plugin's Express.js OAuth example (Anthropic's knowledge-work-plugins repository) is a POST to `https://zoom.us/oauth/token`. Its form-encoded body holds the grant type `authorization_code`, the authorization code and the redirect URI. The client ID and secret travel base64-encoded in a Basic `Authorization` header. On failure, the route logs `error.response?.data` and answers HTTP 500 "Authentication failed".

```javascript
const credentials = Buffer.from(
  `${ZOOM_CLIENT_ID}:${ZOOM_CLIENT_SECRET}`
).toString('base64');

const tokenResponse = await axios.post(
  'https://zoom.us/oauth/token',
  `grant_type=authorization_code&code=${code}&redirect_uri=${REDIRECT_URI}`,
  {
    headers: {
      'Authorization': `Basic ${credentials}`,
      'Content-Type': 'application/x-www-form-urlencoded'
    }
  }
);
```